Moving a curl call that lists Managed Agents sessions from `api.anthropic.com` to Claude Platform on AWS changes the credentials. The line that sends the Anthropic API key is dropped:

```bash
-H "Authorization: Bearer $ANTHROPIC_API_KEY"
```

An AWS key pair signs the request instead:

```bash
--aws-sigv4 "aws:amz:$AWS_REGION:aws-external-anthropic" \
--user "$AWS_ACCESS_KEY_ID:$AWS_SECRET_ACCESS_KEY"
```

This method is AWS SigV4 signing, and it authenticates the Claude API's beta List Sessions endpoint (`GET /v1/sessions`) on that platform.